**/status in Claude Code (local mode)**

The `/status` command in Claude Code (local mode) shows whether local HIPAA coverage is in place for a member of a Claude Enterprise organization. Restart Claude Code first, then run:

```
/status
```

The Organization configuration line should list HIPAA. This result confirms local coverage only. It doesn't show that the unified HIPAA configuration is applied; that status appears in Organization settings > Data and privacy.